To compare plan with actuals, Claude for Manufacturing's morning report takes two CSV or XLSX files from the M365 folder: a planning export, and an MES (manufacturing execution system) export of good and scrap output. Reason-coded downtime events are supplied as CSV by the MES or a historian, and `breakdown-diagnosis` contributes new diagnoses. Day history stored by `morning-plant-pulse` is an input in the overnight Chain 3 run only. A missing `OEE thresholds` line in the plant profile means default thresholds, marked as not confirmed. These inputs supplement the consolidated dataset in the `daily-production-report` skill.